**What a user sees before approving a TRES invoice or bill match**

Someone about to link a blockchain transaction to an ERP invoice or bill sees values they can read: a shortened transaction hash, the deposit account by name and never by id, and a bill or invoice number or the vendor or customer name. Whether fiat will be aligned and whether the entry will sync to the ERP are shown too. Claude holds `subTxId`, `depositAccountId` and the DB `entityId` back for the mutation payload, and later reports results by hash and account name as well. These rules define the summary table in the TRES Finance plugin's `tres-invoice-bill-matching` skill for Claude Code.